An admin-managed group with edit access to a Claude artifact is listed twice in the Compliance API's sharing record, once as a writer and once as a reader, since editing implies viewing. GET `/v1/compliance/activities` reports these `rbac_group_…` identifiers as standing grants, so they recur on each sharing update of a group-shared artifact even if no group grant moved. The `claude_artifact_sharing_updated` activity puts the after-change state in `write_group_ids` and `read_group_ids` and the prior state in `previous_write_group_ids` and `previous_read_group_ids`.